**Why removal comes last when a beta MCP tunnel is replaced**

In Claude Enterprise, an MCP tunnel whose page carries the banner "This is a beta tunnel" runs Helm chart 2 (or earlier) or the research preview's Docker Compose file. Such a tunnel cannot be upgraded in place. A second tunnel takes over from it, and the old one has to stay in service until that happens. The old install's chart is left exactly as it is, because under Argo CD or `helm template` nothing prevents chart 3 from replacing the install.

The procedure has seven steps, and the first three only add. Step 1 sets up the new tunnel, step 2 adds the new connectors, and step 3 moves members onto them. Members have to connect again because the new tunnel has a new domain, which changes the URL of every connector. An Owner adds whichever connectors were not created during setup.

The remaining four steps take things away. The old connectors survive until step 4, when members have connected and an Owner goes to **Organization settings > Connectors** to remove each custom connector that points at the old domain. Step 5 stops the old install.

Step 6 cannot be undone. Archiving is permanent, so the Owner opens the tunnel that has the old domain and only then chooses **Archive** from its three-dot menu. No connect or setup tokens need revoking beforehand, because the old tunnel has none.

Step 7 deletes the credentials of every old install, with commands that do not name `mcp-tunnel-3`, the new install's name. On Helm the credential is the old install's Secret, by default `mcp-tunnel` in the `mcp-tunnel` namespace. On Docker Compose it is the old install's `data/` directory, deleted by its full path.